A free month of service handed to a past-due customer is the typical cost of the wrong system prompt in Anthropic's agent-sdk-workshop customer-support breakout. It happens on ticket T-1050: the customer calls one of two valid $149 charges a duplicate, the agent adopts that framing, skips the account lookup and processes the refund. The prompt behind this outcome, which the breakout labels the lazy prompt, is "You are a helpful customer support agent. Resolve tickets quickly."